**Writing `$` calls in full in a Claude Code mod**

`$` is the mods API that Claude Code passes to each hook of a mod (v2.1.287 or later). Every call on it must be spelled out as `$`, then the namespace, then the method, so that static analysis can find it. Neither `$` nor one of its namespaces may be assigned to a variable, destructured, or indexed with a computed name.

```javascript
$.store.get('notes')   // written in full
const ui = $.ui        // fails: $.ui is used as a value
```